**Q: I'm new to Zoom development. What steps do I follow to post chat messages as myself, not as a bot?**

Posting as a real authenticated user is the job of the Zoom Team Chat API, which uses User OAuth (`authorization_code`) and the `/v2/chat/users/...` endpoint family. The `build-zoom-team-chat-app` skill, in the partner-built Zoom plugin of Anthropic's knowledge-work-plugins repository, gives a six-step getting-started checklist for it:

1. Read the API Selection Guide (`concepts/api-selection.md`).
2. Complete Environment Setup (`concepts/environment-setup.md`).
3. Obtain the Client ID and Client Secret.
4. Add the required scopes.
5. Implement the OAuth flow.
6. Send a first message.

Step 1 matters because the skill warns that choosing the wrong API type early makes auth, scopes and endpoints mismatch, and the implementation fails.